**New to this: to update the self-hosted Agent Proxy on our VM, do I just run `claude update` as myself?**

You type the command in your own terminal, from your own login, but it has to run the proxy's `claude` as the proxy's account. That `claude` is the one named in `ExecStart` in the unit, the proxy's systemd service file. For example:

```bash
sudo -u agent-proxy -H /var/lib/agent-proxy/.local/bin/claude update
```

Here `agent-proxy` is the account and `/var/lib/agent-proxy/.local/bin/claude` is the path. If your unit uses a different account or path, substitute your own. The command updates the proxy account's Claude Code and prints `Successfully updated from` with the old and new versions. The other VM update commands follow the same rule for account and path.